Handling Precautions is one part of protocol Section 6.3 in the clinical-trial-protocol skill, published in Anthropic's anthropics/healthcare repository. It has four items. Cytotoxic precautions, where applicable, cover NIOSH guidelines, closed-system transfer devices, double gloves and a gown. Biohazard considerations cover bloodborne pathogens and the handling of infectious material. Spill management covers spill kit availability, cleanup procedures and reporting. Personnel training states the training requirements for people who handle the intervention.